# Troubleshooting: the MCP Inspector Logs tab stays empty on a modern connection

**Symptom.** A tool call succeeds against an MCP server, but nothing shows up in the Inspector's **Logs** tab.

**Confirm the era first.** The Inspector connects in a legacy era (MCP before the 2026-07-28 revision) or a modern era (as of that revision). Look at the badge on the **Protocol** tab's Messages header, or open **Connection Info**, to see which one was negotiated. The rest of this entry applies to modern connections.

**Likely cause.** Modern MCP has no `logging/setLevel`. A client asks for logs one request at a time by stamping the level into the request's `_meta`:

```json
"_meta": { "io.modelcontextprotocol/logLevel": "debug" }
```

A server MUST NOT emit `notifications/message` for a request that did not opt in, so an unstamped request yields no logs.

**Checks.**

1. Open the Logs tab and read the **Log Level per Request** control. At **Off**, the Inspector omits the `logLevel` key entirely, and an empty panel is correct behavior, not a bug. Pick a level and call the tool again.
2. Inspect the request body in the **Network** tab. The stamp should be present on every request sent after the level was chosen.
3. Look for `modernLogLevel: "off"` on the server entry. The Inspector's per-server default is `debug`, the most verbose level, because it is a debugging tool. That setting reverses the default and opts the server out.

**Where the logs travel.** Logs emitted while a request is being handled ride that request's SSE response stream.

**Known reference.** The test server config `test-servers/configs/logging-modern-http.json` in the Inspector repository reproduces modern logging.